The `inbound/` README of the litigation-legal plugin, in Anthropic's anthropics/claude-for-legal repository, lists regulator inquiries in its workflow table as a "future skill". No triage command and no outputs are given for them yet. The table's other two rows do name commands: `/litigation-legal:demand-received [path]` for a demand letter received and `/litigation-legal:subpoena-triage [path]` for a subpoena served on the company.